**We're midway through a Zoom Phone migration using the Zoom plugin's service pattern. My understanding is that the fallback handling for old fields is meant to be temporary. Is that so?**

That is correct. The Phone API Service Pattern example in the Zoom plugin, part of Anthropic's knowledge-work-plugins repository, closes with two operational notes. The first advises adding explicit logging whenever the fallback fields `call_logs` or `call_path` are encountered. The second says, "Remove fallback path once migration is complete." In the example's code, the `call_logs` fallback appears in the `getCallHistory` function, in the expression `data.call_history || data.call_logs || []`. The sample code contains no logging itself, so that part is for you to add.